Rosa keeps the books for a small landscaping company, and last spring her CPA had to rework a quarterly tax figure from scratch because nobody had written down how it was reached. She wants this quarter's estimate to arrive in a form the CPA can adjust.

The tax-season-organizer skill in Anthropic's small-business plugin, part of the knowledge-work-plugins repository, has two non-negotiable rules for its quarterly estimated tax document. The tax year goes in the header. The Assumptions section lists every assumption: the bracket rate, the business structure, the exclusion of state taxes, the deductible half of self-employment tax, and the deductions that were not applied.

The skill's reasoning is that these assumptions are the levers the accountant adjusts. If one is missing, Rosa's CPA has to rebuild the calculation. The full document structure lives in the skill's `reference/output-formats.md`.